Sharing a single result is an option in Claude Science that is separate from sharing a chat. A shared chat gives teammates a view-only copy of the conversation so far. With single-result sharing you pass along one result from your analysis, such as a figure or a table, and the chat itself isn't shared.